**Reaching chat, Cowork, and Claude Code from one server**

A developer who wants a product to be usable in Claude chat on web, desktop, and mobile, as well as in Cowork and Claude Code, gets that reach from a single component. It is the remote MCP server that the developer builds and hosts, and that the MCP connector in the Claude plugin points at. People can start using the product on those surfaces once that server is live.